**The `did not answer within <n>ms` rejection**

A rejection reason that ends `did not answer within <n>ms` tells a Claude Code mod that a call into another mod's method ran out of time. The `<n>` stands for the limit that applied, and that limit is never below 10 seconds. The timeout doesn't cover async generator methods. It does cover the other methods that a different mod added through its `engine.create` hook.